Copying an older project's setup seems like the quickest way to launch a seating-chart assistant for a wedding-planning service. The older project calls Claude with a credential attached to no person and no service account, and the developer considers making another one the same way.

That credential is a workspace key, a legacy type of Developer API key that comes from choosing **Not linked** as the **Linked account** in the Claude Console. It acts as no one, works only in the workspace it was created in, and stops working when that workspace is archived.

New integrations should use a personal key or a service account key instead. Both are tied to an identity, so they don't outlive the people or service accounts that own them. For the seating assistant, a personal key suits a tool only the developer runs, and a service account key suits a shared workload.